**Q: Who is Carta Healthcare? It's a brand-new startup, right?**

It is older than that: Carta Healthcare was founded in 2017. The company works in clinical data management and is led by CEO Brent Dover. Anthropic profiled it on April 8, 2026 in the series "How startups build with Claude." According to that article, Carta Healthcare had grown 10x in the previous three years and supported more than 125 hospitals. Its listed stack was Claude in Amazon Bedrock. Carta Healthcare's platform, Lighthouse, handles clinical data abstraction, which means turning patient records into data that hospitals can submit to clinical registries.